Without access to a domain's DNS records, you can't add the TXT record that proves control of it, so secure that access before publishing a Linked billing app (Claude Platform OAuth, beta), unless your organization proved the domain earlier. A domain that a hosting service shares among its users won't qualify; it has to be yours. Both requirements attach to one field, which also can't be left empty at publishing: the app's homepage.